While handing over an observatory's image-calibration agents, the departing engineer lists every expiry date for her successor. The yearly credential is already written down, but a longer-lived item from the original install is missing.

That item is the dispatcher's certificate. In a Kubernetes install of self-hosted Claude Managed Agents, the dispatcher polls the server for work and gives each session a sandbox pod. Its certificate is valid for 825 days and has to be renewed before it expires, separately from the 365-day environment key.

Renewal reuses part of the install. Return to the step "Create the sandboxes' namespace and certificate," and repeat its `openssl` command along with the two `kubectl` commands that come after it. Finish by restarting the dispatcher:

```bash
kubectl -n cma rollout restart deployment/cma-dispatcher
```